Code that is meant to pick up one session's results in Claude Managed Agents can end up handling unrelated uploads instead. The symptom is a Files API listing that holds every file uploaded to the account, when the developer expected only what a single session saved to `/mnt/session/outputs/`. The cause is a List request, `GET /v1/files` or the TypeScript SDK's beta method `client.beta.files.list`, sent with no filter. The missing parameter is `scope_id`, which appears over HTTP as `GET /v1/files?scope_id=...`.